A support operations lead at an online retailer wants software that handles the parts of her team's work that only her company does, and she wants to know whether anyone is running such a thing at volume. Zendesk, a large North American software company that provides AI for customer and employee service, built a way for its customers to create their own AI agents for exactly those business-specific parts of service work. Zendesk calls them custom agents, and they run on Claude. On the question of volume, Anthropic's Zendesk case study reports that the custom agents went from zero to 1 million executions in the first seven weeks of early access. That count covers the early access period, before general availability.